While debugging a support panel in Claude, Owen prints the sites it is permitted to show and finds his company's billing site, which he never named for that panel. He had assumed that his own list set the boundary.

In an MCP App, the origins declared in `_meta.ui.csp.frameDomains` are not a limit on what a view (one rendered instance of the app's UI) can embed. The list Claude reports through `app.getHostCapabilities()?.sandbox?.csp?.frameDomains` can include origins that the connector's Connectors Directory listing allows, even when they weren't declared for that view. Owen's listing allows the billing origin, which explains the extra item.

He shouldn't count on the extra origin either. Claude can restrict a view to the origins declared for it, so if Owen puts the billing site in an `<iframe>`, he adds it to that view's declaration.